Lena administers Claude for a logistics firm. The support team needs Claude to look into their ticketing system from Slack, but the company-wide social channel has no use for that. She has been wondering whether she must set this up person by person.

She doesn't. Claude Tag, Claude working inside Slack channels, uses Claude Tag connectors, which extend a session's reach into an organization's own systems. An organization admin applies access at one of three levels: all of Slack, one workspace, or a single channel. The admin can apply it directly or through a bundle.

Lena applies the ticketing connector to the support channel alone. The same request can then do more there than in the social channel. Everyone in the support channel works with the same capability, from the newest hire to the team lead.